**Q: Zoom OAuth error 4700 just means my token is missing, right?**

Only sometimes. The OAuth error reference in the Zoom plugin, a partner-built Claude plugin for Zoom integrations, lists three forms of 4700, and the message tells them apart.

- With the message "Token cannot be empty.", the token is missing. Verify that it is present in the header and that its value is correct.
- With an empty message, the cause can vary depending on the API. Use the tracking ID to find additional information in the logs, and contact Zoom for further assistance.
- With an exception message, 4700 is a catch-all for unexpected errors. Report the error code to Zoom.

Only the first form points to a missing token.